One generic function handles every Claude setting in a hotel group's Slack admin tool: write it on a workspace or channel, blank it to remove it, and cache the last value written. The setting for how Claude joins conversations keeps breaking that function.

That setting is `reply_mode` in the Claude Tag API (beta, header `experimental-claude-tag-2026-10-21`, for Claude Enterprise organizations only), and it departs from the other five settings in three ways:

1. Only a channel stores it. A workspace's JSON always shows `null`.
2. It can't be cleared. Storing `{"type": "automatic"}` restores Claude's default behavior.
3. People change it as well. A mode that a person picks in Slack or claude.ai replaces the stored one, even in Claude Tag read-only mode.

The tool needs a separate path for `reply_mode`: write it to channels only, reset it with `automatic`, and read it again instead of trusting the cache.